Two contract reviewers start this week and one leaves on Friday. The review team lead has to update who belongs to which team in RelativityOne and then confirm the result.

Governing access is one of the stated uses of the Relativity plugin for Claude, and six of its tools handle RelativityOne users and groups. `relone_list_users` and `relone_list_groups` list the people and the groups. Membership changes go through `relone_add_user_to_group`, which suits the two newcomers, and `relone_remove_user_from_group`, which suits the departing reviewer.

The remaining pair has similar names and approaches membership from opposite directions. `relone_list_user_groups` starts from a user and lists that user's groups, while `relone_list_group_users` starts from a group and lists its users. The lead's question about who is now on the review team matches `relone_list_group_users`.